**Q: Presumably League ran a proper vendor comparison before standardizing on Claude, given it's in healthcare?**

It did not. According to Anthropic's case study, a new generation of Claude models arrived in December, and League teams that were already experimenting saw a step change in what agents could carry. League's leadership then skipped the usual formal head-to-head evaluation, in which tools are pitted against each other for weeks, and committed to Claude. Jordan Christensen, League's SVP of Data and AI Engineering, gave the reasoning: "The pace of change is so fast that your bake-off is going to be wrong as soon as you finish the bake-off. We'd rather pick the direction we believe in and go deep."